**Claude Code and Claude in other apps**

Claude Code is Claude in the terminal and editor, meant for engineers and developers. It is one of the places Claude appears beyond chat, which is where most people start. Claude also runs inside apps where people already work: Excel, Word, PowerPoint, Outlook and Chrome. It is available on mobile as well.